**Where AI fits in stalled security projects**

Anthropic's series "Giving defenders the advantage" opened with six steps for finding and closing security gaps right away, most achievable in days or weeks. On December 18, 2026 it continued with Michael Moore's "Seven security projects for defenders to start now," which covers longer-term hardening against AI-enabled attacks. Moore, Anthropic's Cybersecurity Lead, grants that the ideas are familiar and that they demand time, budget and, in many cases, buy-in beyond the security team. Two things make them timely in his view: the time defenders have when something goes wrong has changed, and in Anthropic's experience AI can now take on much of the work that used to stall such projects.

Legacy migration is one case. Moore says models are increasingly efficient at four tasks: reading old code, documenting it, writing the tests it lacks, and ensuring that a migration or rewrite passes those tests. Migrations that were once too expensive to justify are therefore worth considering again. A legacy system that can't be rebuilt should meanwhile be isolated, closely monitored and given a replacement date.

Log analysis is a case where teams have to prepare the ground for agents. Moore compares an agent to a new analyst: either may draw the wrong conclusion from an undocumented field. He recommends documenting what each field means, using consistent identifiers for users, hosts and workloads, synchronizing clocks, recording events in UTC and, when possible, normalizing events to a common schema such as OCSF.